**How do I run the MongoDB Atlas fraud-review agent, and can it run in CI with nobody watching?**

*My Claude Managed Agents session exists, but the cookbook's human gate sounds like it would hang an automated test.*

Running it takes three steps in your Python application: open the session's event stream, send the queue of pending transactions, and drive the cookbook's `run_gate_loop` function. The loop services data-tool calls automatically from `HANDLERS`, the dict that maps tool names to host-side functions, and it pauses for a human when the agent calls `escalate`.

For CI, set `AUTO_APPROVE`. The gate then resolves deterministically. Despite the name, it doesn't approve everything: it concurs with the agent's recommendation, except on the seeded structuring case (`txn-review-struct`), where it overrides the agent so that a differing human verdict is visible. Without `AUTO_APPROVE`, you are prompted inline for each decision.